**Q: Is `mcp_toolset` all or nothing? My Claude Managed Agents agent needs just two tools from the Linear MCP server.**

You can pick individual tools with an allowlist pattern. On the `mcp_toolset` entry, which grants the agent access to one MCP (Model Context Protocol) server, set `default_config` to `{"enabled": false}` so that tools start disabled. Then add a `configs` entry with `enabled: true` for each tool you want. The `name` in each entry is the bare tool name, as the server reports it.

```json
{
  "type": "mcp_toolset",
  "mcp_server_name": "linear",
  "default_config": { "enabled": false },
  "configs": [
    { "name": "<first tool name>", "enabled": true },
    { "name": "<second tool name>", "enabled": true }
  ]
}
```

Replace the two placeholders with the server's real tool names.